Faster movement of work into production, with the resulting capacity redeployed against the firm's business priorities, was one outcome Anthropic reported on November 9, 2026 from a firm-wide rollout of Claude. The firm was JPMorganChase, and the part of it where Anthropic located this result was the Commercial and Investment Bank.